Claude Duet, Anthropic's proactive agent app, has defenses against hidden instructions and prompt injection. Anthropic says these defenses come from its browser-use research. The company adds that its models and safeguards also cover this risk more broadly. These protections are part of the years of security, safety, and privacy work on agents that Anthropic says Claude Duet draws on.